**Opening network hosts for a single sandboxed command**

When Claude Code runs in auto mode with sandboxing, a Bash, PowerShell or Monitor command may need to reach particular hosts. Since version 2.1.271, those hosts go through review along with the command, access to them is granted to that command and to no other, and any different host is refused. The name of this mechanism is per-command `allowed_domains`.